**Textbook passage: preconditions for mounting a memory store**

When a self-hosted worker in Claude Managed Agents (beta) claims a session with a memory store attached, it mounts the store as a directory under `/mnt/memory`. Three conditions can block that.

The first is the token. Each work item carries a per-session `secret` (`Secret` in C# and Go), which your code must forward to the worker. Without it, the log reads `the work item carried no sessions token` (Go's `ErrSessionMemoryNoToken`) and the work item fails. An organization that does not have memory stores on self-hosted sandboxes enabled sees the same line, so contact support if a worker that polls and runs sessions in a single process logs it.

The second is permission. The pair `cannot create the memory store's folder` and `the worker host must make this mount path writable` means that the worker's user cannot make directories under `/mnt/memory`. Create that directory and `chown` it to the user. macOS hosts follow a separate preparation procedure.

The third is a free path. Another session on the same filesystem may hold it, which produces `something already exists at the memory store's path`. Running both together requires isolating them.

A mount failure is quiet: the worker logs it and fails the work item, while the session rests at `idle` with a `requires_action` stop reason and no error event. Sync failures likewise appear only in the log, whereas a refused write to a read-only store reaches the agent as a tool error. After repairing the host, send `user.interrupt` to requeue the work, and the next claiming worker retries the mount.